Changing every indicator that a Ministry of Health collects, or the way it collects them, is out of reach for the International Rescue Committee (IRC) even inside a single country. Ministries vary in structure, from top-down to more local, and their tracked indicators may hold steady or shift quickly with local, subnational or national leadership. This account of why frontline health data is difficult comes from Kristy Crabtree, the IRC's global lead of technology for programs, in Anthropic's Q&A on the IRC's Claude pilot in Burkina Faso.